Election night is three weeks away, and a civic-information chatbot expects far more visitors than usual. Its lead developer wants to know how close recent Claude traffic has come to the organization's ceilings.

Answering that takes two numbers from two APIs on Claude Platform. The Usage and Cost Analytics API supplies past usage. The Rate Limits API supplies the configured limits. Comparing the first against the second shows the headroom.

For the limits side, call `/v1/organizations/rate_limits` (`client.organization.rate_limits.list()` in the Python SDK) with Admin API credentials. Each entry is a rate limit group with a `limits` list of `{type, value}` pairs, such as `requests_per_minute` or `output_tokens_per_minute`. On `model_group` entries, the `models` list names every model ID and alias that counts against the group, so the developer can compare the usage of all those models with the group's single set of limits.